# What a row from List User Activity contains

Organizations on a Claude Enterprise plan can read per-member usage through List User Activity, `GET /v1/organizations/analytics/users`, an endpoint in the beta part of the Claude API. The API key must carry the `read:analytics` scope, and the request may include an optional `anthropic-version` header, whose value is a string. The response holds a `data` array in which every element is a `BetaAnalyticsUserActivity` row.

**Identity.** A row names the member it describes in the `user` object, which has three fields: `type`, which is always `"user"`; `id`, a tagged identifier of the form `user_...`; and `email_address`. On a row that aggregates several users, `user` is null.

**Products.** Activity is divided by product, with one object for each:

| Field | Product |
|---|---|
| `chat_metrics` | Claude.ai |
| `claude_code_metrics` | Claude Code |
| `cowork_metrics` | Cowork |
| `design_metrics` | Claude Design |
| `office_metrics` | Office Agent |
| `science_metrics` | Claude Science |

Office Agent activity has a second level of division. Inside `office_metrics`, the fields `excel`, `outlook`, `powerpoint` and `word` each report activity within one Office product. Web searches sit at the top level of the row in `web_search_count`, the number of searches performed.

**Unified chat.** Chat and Cowork unified is the name for Cowork's features offered inside claude.ai chat. Activity recorded while a member had it turned on goes into `chat_cowork_unified_metrics`, an optional object with two parts: `chat` for chat activity and `sessions` for Cowork activity. Where Chat and Cowork unified is not available, the response leaves this field out altogether.